**First check before trying a local MCP server in Claude's desktop app**

Once a local Model Context Protocol (MCP) server is built, the next step is to try it from a host application. That step has a prerequisite: the host needs to be on the machine and current. A new install comes from https://claude.ai/download, while an existing install needs updating to the newest release. The app in question is Claude for Desktop, and configuring it for the server comes after this check.